**Q: Is there a quick lookup for Zoom Video SDK error numbers? My Linux logs only show codes.**

The Zoom plugin, a partner-built Claude plugin in anthropics/knowledge-work-plugins, lists nine codes in its Linux troubleshooting guide:

| Code | Name | Meaning |
|---|---|---|
| 0 | Success | Operation succeeded |
| 2 | Internal_Error | SDK method called from wrong thread (use g_idle_add) |
| 7 | Invalid_Parameter | Wrong domain, missing PulseAudio, or missing zoomus.conf |
| 1001 | Auth_Error | Authentication failed |
| 1003 | Auth_Wrong_Token | Invalid JWT |
| 1004 | Auth_Expired_Token | JWT expired |
| 3001 | Session_Join_Failed | Failed to join |
| 3008 | Session_Need_Password | Password required |
| 3009 | Session_Password_Wrong | Wrong password |

Codes 1001, 1003 and 1004 concern authentication, while 3001, 3008 and 3009 concern joining a session.